Claude Fable 5 differs in behavior from Claude Opus 4.8 in several ways. Because of those differences, a prompt written for Claude Opus 4.8 might need updating, and so might the scaffolding, meaning the application setup built around the model. The size of the capability gain in Claude Fable 5 also gives developers a good reason to look again at their existing instructions, tools, and guardrails and decide which of them are still needed.